**`sandbox.filesystem.allowRead` and `sandbox.credentials.preset` in Claude Code**

`sandbox.filesystem.allowRead` is the Claude Code setting that reopens a single credential location that the Bash sandbox hides by default (macOS, Linux, and WSL2, v2.1.341 or later). Add the location's exact path to it in your user settings, and sandboxed shell commands can read that location again. `sandbox.credentials.preset` controls the list as a whole: set it to `"none"` in the same file to turn all of it off. If your organization restricts `allowRead` to managed settings, ask your administrator to make the change.